You may want Claude Code to get your attention once a task completes or a permission prompt is left waiting. The terminal bell can serve as that signal. To have notifications delivered this way, add the line `"preferredNotifChannel": "terminal_bell"` to a settings file; in your personal `~/.claude/settings.json` it takes effect for all the projects you open.